An admin at a mobile banking app studio proposes shortening the organization's conversation retention and says it can always be raised again. The developer who mines old laptop coding sessions for onboarding examples needs to know what that would do.

Local session transcripts, meaning sessions on users' machines, are available through Claude Platform's Compliance API for Claude Enterprise data. Their retention has three cases:

- The default is 6 years.
- When the organization sets a finite custom conversation retention period, that period governs.
- Organizations with HIPAA readiness enabled have 30 days.

A finite custom period applies even when it is shorter than 6 years. Raising it later does not restore transcripts that have already expired, so the admin's undo plan fails for those. The developer should export every transcript that must outlast the period before it expires.